**Forecasts that were 2× too rosy and 2.8× too grim**

Measured cost projections for Claude model and effort combinations have erred in both directions: roughly 2× on the optimistic side and 2.8× on the pessimistic side. A single forecast above a threshold therefore proves little. To conclude that a tier at low effort cannot undercut the next tier down at medium effort, every projection within the documented error band must stay out of reach of that cost. This comparison is the price bar used by the cost-plausibility screen.